sf-cms, one of the skills in the Cirra AI Salesforce Admin plugin, is described on its Claude marketplace listing as a "Salesforce CMS content expert." It is meant for cases where a user wants to create, update, clone, publish, unpublish, tag or search CMS managed content. The skill also covers managing CMS workspaces (also called spaces), folders and channels.